`internalAccount` is the TRES GraphQL query that the `tres-asset-balance-validation` skill, in the TRES Finance plugin for Claude Code, uses to fetch wallets and balances. The skill's version asks for each wallet's identity fields, exchange flag, platforms and balances:

```graphql
query {
  internalAccount {
    results {
      id
      name
      identifier
      isExchange
      platforms
      balances {
        amount
        asset {
          symbol
          contract { identifier }
        }
        fiatValue { value unitPrice fiatCurrency }
      }
    }
  }
}
```

The skill notes that `amount` is returned as a string, not a number, so it must always go through `float()` before arithmetic.